WebSocket MCP servers, one of the Model Context Protocol server types supported in Claude Code plugins, have five listed use cases in the server types reference of the plugin-dev toolkit. They are real-time data streaming, live updates and notifications, collaborative editing, low-latency tool calls, and push notifications from the server. The reference belongs to plugin-dev's mcp-integration skill in anthropics/claude-plugins-official.